**Off by default, on by name**

Sometimes an MCP server offers more tools than a Go application wants Claude to see. The fix takes two steps inside the toolset of a beta MCP connector request to the Claude API. First, flip the baseline so tools start disabled. Second, list the exceptions and enable each one. The baseline is `DefaultConfig`, set to an `anthropic.BetaMCPToolDefaultConfigParam` whose `Enabled` is false, and the exceptions live in `Configs`. The arrangement is called allowlist mode.

```go
toolset := &anthropic.BetaMCPToolsetParam{
    MCPServerName: "my-server",
    DefaultConfig: anthropic.BetaMCPToolDefaultConfigParam{Enabled: anthropic.Bool(false)},
    Configs: map[string]anthropic.BetaMCPToolConfigParam{
        "search_tickets": {Enabled: anthropic.Bool(true)},
    },
}
```